**Does merely opening Claude Code make someone a daily active user? Asking about the Claude Enterprise Analytics API.**

Not by itself. A Claude Code session makes a user active for the day only when two conditions hold: the session is associated with your Claude Enterprise organization, and it included tool use or git activity. Local and remote sessions are treated alike. A session with neither tool use nor git activity does not qualify.

Two other routes also make a user active, and each is sufficient alone:

- sending at least one chat message in Claude
- having at least one Cowork session with tool use or message activity

A developer whose Claude Code session did nothing that day still counts as active if they sent one chat message.